**Bash tool: supported models**

The Claude API bash tool (`bash_20250124`), which lets Claude request shell commands that an application runs, is supported by models that include the following:

- **Fable:** `claude-fable-5-2`, `claude-fable-5-1`, `claude-fable-5`
- **Mythos:** `claude-mythos-5-2`, `claude-mythos-5-1`, `claude-mythos-5`, `claude-mythos-preview`
- **Opus:** `claude-opus-5-6`, `claude-opus-5-5`, `claude-opus-5`, `claude-opus-4-8`, `claude-opus-4-7`, `claude-opus-4-6`, `claude-opus-4-5-20251101`
- **Sonnet:** `claude-sonnet-5-6`, `claude-sonnet-5-5`, `claude-sonnet-5`, `claude-sonnet-4-6`
- **Haiku:** `claude-haiku-5-5`, `claude-haiku-4-5-20251001`